**Q: When another model takes over after a refusal, does it get my warm prompt cache and earlier thinking? What about service tier and compaction?**

With the `fallbacks` field (server-side fallback, beta, Claude API), some things carry over and some don't.

A prompt cache belongs to a single model, so the fallback model doesn't read the one that the first model built. With preserved thinking, any thinking blocks that the fallback model can't read are absent from what it answers from.

Every attempt uses the `service_tier` on your request. Compaction and context editing carry over too, with one limit: if a summary is declined, that doesn't trigger a fallback.